**What does Anthropic keep in its devcontainer-features repo on GitHub? I saw the name go by and couldn't tell if it has anything to do with Claude.**

It does. The GitHub repository anthropics/devcontainer-features contains Dev Container Features, and one of them installs the Claude Code CLI, the command-line interface for Claude Code. A Feature of this kind is something you add to a dev container by listing it in the container's `devcontainer.json` file. For background on the format, the repository's README links to https://containers.dev/implementors/features/. Alongside the Claude Code CLI feature itself, the repository carries automated tests for that feature.